**Forum answer: "Do I have to convert MCP tools before Claude can use them in .NET?"**

> I have a remote MCP server and an app on the Anthropic C# SDK. Must I write an adapter for the server's tools?

No adapter is needed. The Anthropic C# SDK includes an implementation of `IChatClient`, an interface that belongs to the `Microsoft.Extensions.AI.Abstractions` library. Because of it, `AnthropicClient` can be used with other libraries that integrate with those core abstractions, and so can `Anthropic.Services.IBetaService`. The MCP C# SDK (`ModelContextProtocol`) is such a library: its tools work directly with an `AnthropicClient` exposed through `IChatClient`.

This program uses Claude Opus 5.6 and the MCP server at `https://learn.microsoft.com/api/mcp`:

```csharp
using Anthropic;
using Microsoft.Extensions.AI;
using ModelContextProtocol.Client;

AnthropicClient client = new();

McpClient learningServer = await McpClient.CreateAsync(
    new HttpClientTransport(new() { Endpoint = new("https://learn.microsoft.com/api/mcp") }));

IChatClient chatClient = client.AsIChatClient("claude-opus-5-6")
    .AsBuilder()
    .UseFunctionInvocation()
    .Build();

ChatOptions options = new() { Tools = [.. await learningServer.ListToolsAsync()] };

Console.WriteLine(await chatClient.GetResponseAsync("Tell me about IChatClient", options));
```

A few details to copy exactly:

- The argument of `AsIChatClient` is the model ID written as a string, here `"claude-opus-5-6"`. The pipeline then continues with `AsBuilder()`, `UseFunctionInvocation()` and `Build()`.
- `McpClient.CreateAsync` opens the connection and receives an `HttpClientTransport` whose `Endpoint` is the server's URL. Replace the URL with your own server's.
- The result of `ListToolsAsync()` is spread into the `Tools` property of a `ChatOptions` object.
- The tools travel in that `options` object, so pass it as the second argument of `GetResponseAsync`, after the prompt.